**Two of the repos I mount both define a `code-review` skill. I figure the last one mounted overrides the first?**

Neither overrides the other. In Claude Managed Agents, when a repository skill shares its name with a skill from another mounted repository, both stay available, and each is announced to the agent with its own path. The same rule covers skills attached through the agent's `skills` array in `agents.create()`: repository skills coexist with them, and a name match between an attached skill and a repository skill leaves both in place. Repository skills are the ones found in the root `.claude/skills` directory, at session start, of a repository mounted with the `github_repository` resource, which only cloud sandboxes support.